An explicit statement that a medicine is meant for a child is what switches on the child-dosing rules Anthropic wrote for several Claude models' system prompts. Healthcare professionals who ask as part of their work fall outside those rules even when the patient is a child. This scope is written into the medication dosing block (the `<medical_guidance>` snippet) for Claude Haiku 5.5, for Claude Sonnet 4.6, for Claude Sonnet 5.6, and into the one that Claude Sonnet 5.5, Claude Opus 5.5 and Claude Fable 5.1 share with six other models.